Which imports belong at the top of a Java file that sends one message to Claude? With the Anthropic Java SDK, two are for the client and three are for the request and reply. The client is built with `com.anthropic.client.okhttp.AnthropicOkHttpClient` and typed as `com.anthropic.client.AnthropicClient`. The request parameters, model constant and response come from `MessageCreateParams`, `Model` and `Message`, all under `com.anthropic.models.messages`.

```java
import com.anthropic.client.AnthropicClient;
import com.anthropic.client.okhttp.AnthropicOkHttpClient;
import com.anthropic.models.messages.Message;
import com.anthropic.models.messages.MessageCreateParams;
import com.anthropic.models.messages.Model;
```